**ID token signing algorithm** is the Claude Console setting that moves a Sign in with Claude (beta) app between ES256 and RS256. Changing it requires the Admin role in the Claude Console organization. Open the app from the OAuth apps page, go to the **Settings** tab, set the field to **RS256**, and click **Save changes**. Choosing **ES256** in the same field switches the app back.